**Q: Concrete example of Level 1 vs. Level 2 vs. Level 3 in Claude Cowork adoption?**

Anthropic's guide "Deploying Claude across your organization" illustrates these adoption levels with a sales rep. She has been running a call-prep workflow by hand. When she turns that workflow into a `/call-prep` skill, she crosses from Level 1 to Level 2, and the skill is now an asset that the rest of the organization can inherit. When she schedules the skill to run before every calendar event tagged "external," she is at Level 3. In the guide's rollout framework, champions (the early adopters leading the pilot) are expected to reach Levels 2 and 3 during the Pilot phase in Months 2-3.